A reply from Claude in a Slack thread that shows (fast) means that fast mode is on for that thread. The Claude Code 2.1.290 changelog added this mode to Claude Tag. Turning it on may move the thread to Opus, which happens only if needed. A user leaves the mode with `!fast off` and enters it by mentioning Claude with `!fast`.